Users of a live coding assistant complain that long answers take too long to finish appearing. The team wants quicker output without changing models and is willing to pay more for it.

Claude's fast mode fits. It provides up to 2.5x higher output tokens per second at premium pricing. Prices per million tokens, in USD:

| Model | Input | Output |
| --- | --- | --- |
| Claude Fable 5.2 | $16 | $80 |
| Claude Mythos 5.2 | $16 | $80 |
| Claude Opus 5.6 | $8 | $40 |
| Claude Opus 5.5 | $8 | $40 |
| Claude Opus 5 | $10 | $50 |

Fast mode is in research preview for Claude Opus 5. These rates hold across the full context window, including requests over 200k input tokens. An assistant on Claude Opus 5.6 that loads 300,000 tokens of uncached repository text pays the same $8 rate, or $2.40 for that input.